**Where to look when a user can't sign in to a managed MCP server**

An administrator diagnosing a failed sign-in to a managed Model Context Protocol (MCP) server has two places to check. One is Claude Desktop, which displays some of the messages to the user. The other is a log file kept on that user's device, in the logs directory, named `main.log`. When the network is the suspected cause, search the file for the server's name together with the word `failed`, and read from the `[error]` line that holds both.